**Create Tunnel in the Claude API**

Create Tunnel is the Claude API endpoint `POST /v1/tunnels`, reached at the full URL `https://api.anthropic.com/v1/tunnels`. A successful call creates an MCP (Model Context Protocol) tunnel. The endpoint belongs to the Tunnels API, which is in research preview and may change without a deprecation period. Every request to it needs the header `anthropic-beta: mcp-tunnels-2026-06-22`.